An embedded engineer building smart-thermostat firmware retypes two things into Claude Code each morning: how she likes commit messages worded, and how this codebase's hardware tests are run. Both fit custom Agent Skills, which in Claude Code are directories containing a `SKILL.md` file that Claude discovers and uses automatically, with no API upload.

Location sets the sharing scope. A personal Skill lives in `~/.claude/skills/`, and a project-based Skill lives in `.claude/skills/`. Her commit preferences are her own, while the test procedure belongs to the project:

```text
~/.claude/skills/commit-style/SKILL.md
.claude/skills/hardware-tests/SKILL.md
```

If another firmware group wants either one, Claude Code plugins offer a further way to share Skills. Both Skills remain separate from claude.ai and the Claude API, and using them there takes a separate upload.